**On-demand compaction: Claude API availability table**

On-demand compaction, which returns a conversation summary when a request sets the `compaction` parameter, is in beta on select models. The Claude API offers it through the Messages API with the `compact-2026-09-04` header.

| Family | Listed versions |
| --- | --- |
| Claude Haiku | 5.5 |
| Claude Sonnet | 4.6, 5, 5.5, 5.6 |
| Claude Opus | 4.6, 4.7, 4.8, 5, 5.5, 5.6 |
| Claude Fable | 5, 5.1, 5.2 |
| Claude Mythos | 5, 5.1, 5.2, Claude Mythos Preview |